Planning, interpreting and executing can be assigned to separate parts of an agentic research assistant. In one such design, a "quiver" (a collection) of models carries out the concrete tasks, one component acts as interpreter of the plan, and the plan itself comes from another component as a program in a custom language. That language is Turing-incomplete, so it is less expressive than a general-purpose programming language. This design was presented at Code with Claude in the session "Making agentic workflows trustworthy and verifiable with a custom DSL", DSL being short for domain-specific language.